**Where `output_file_too_large` comes from**

The error code `output_file_too_large` in a beta Claude Messages API response belongs to bash code execution. It is one of five codes in that set, the others being `execution_time_exceeded`, `too_many_requests`, `unavailable` and `invalid_tool_input`. Those four also appear on `code_execution_tool_result_error`, which does not list `output_file_too_large`. The five-code set is the `error_code` field of `bash_code_execution_tool_result_error`.